At ~2,500 words, interactive-commands.md is the longest of seven files holding detailed specifications on Claude Code slash commands. Two files follow at ~2,200 words each: testing-strategies.md and marketplace-considerations.md. Next come documentation-patterns.md at ~2,000 words, plugin-features-reference.md at ~1,800 and advanced-workflows.md at ~1,700. The shortest, at ~1,200 words, is frontmatter-reference.md. Together they are the reference files of the command-development skill in the plugin-dev toolkit.